Preparing a talk for her department, an engineering manager wants a real example of how a very senior technical leader works day to day with AI coding tools. One comes from Spotify's Office Hours interview with Boris Cherny, creator of Claude Code. Niklas Gustavsson, Spotify's Chief Architect and VP of Engineering, said: "Now I find myself having five agents working in the background, and my way of interacting with them is very different from the way that I was working a year or two ago." Agents here means AI coding tools that he leaves working on tasks. The figure of five describes his own habit at the time of the interview, and he gave it while explaining why his worry about losing the mental challenge of coding had proved wrong. She can quote it as one person's account of his routine.